# Troubleshooting: a Claude Tag credential's host is refused

**Applies to:** the Claude Tag API (beta, Claude Enterprise organizations only, header `anthropic-beta: experimental-claude-tag-2026-10-21`).

**Symptom:** a request to change a credential in a Bundle returns status `400`, and the message names `allowed_hosts` or `auth.token_endpoint`. A Bundle is the object that holds credentials and domain entries, among other things. Read `error.details.error_code` to tell two causes apart.

**`credential_host_not_allowed`.** The request includes a host that no credential may reach, such as one of Anthropic's own. Drop the host.

**`credential_host_restricted`.** A domain entry, which the message calls a network rule, blocks requests to one of the credential's hosts or its token endpoint, or holds them for approval. The entry may sit in any Bundle, including one attached somewhere else. An entry that blocks only some methods or paths still counts.

If the credential doesn't need the host, drop it. Otherwise, work through these steps:

1. List your Bundles and read the domain entries of each.
2. Find a block entry that matches the host. Entries that require approval show up as block entries too.
3. Decide whether lifting the block is safe wherever that entry's Bundle applies.
4. If it is, update the entry to list only the hosts that must stay blocked, and replace any wildcard that covers your host. When no host needs to stay blocked, delete the entry.
5. If the API refuses the change, make it in claude.ai.

**No matching entry turns up.** The API doesn't list Bundles that Claude Tag manages, so the search can miss the entry. Look in claude.ai next, and ask your Anthropic account team if it isn't there either.